A developer is moving a warehouse stock-lookup bot from Claude Fable 5 to Claude Fable 5.2. Her organization already has customer-managed encryption keys set up. The bot used to force a tool call, and she plans the usual replacement of marking the tool strict so its input always matches the schema.

That plan won't work in her organization. With customer-managed encryption keys, structured outputs aren't available for Claude Fable 5.2, and that covers both strict tool use (`strict: true` on a tool) and JSON outputs. Forcing the call is not an option either, since `tool_choice` values `{type: "any"}` and `{type: "tool", ...}` return a 400 error on `claude-fable-5-2`.

She should keep `tool_choice` at `{type: "auto"}`, give an explicit instruction that names the lookup tool, and leave out `strict`. Her own code then validates the tool input before running the stock lookup.